**Ordering your own mods as an individual Claude Code user**

A developer with several personally installed mods (code-running plugins) can decide which go earlier and which go later, provided the setup isn't managed. On a machine that has managed settings or a `managed-mcp.json` file, or in a session signed in through a Team or Enterprise `/login`, the user-level choice is ignored. Whether the built-in policy guard loads stays the same whatever the user lists. When those conditions allow it, the order goes in `~/.claude/settings.json` under the keys `prependPlugins` and `appendPlugins`.